**Who writes the prompt when you point Claude Code at a subagent**

When you direct one task to a specific subagent in Claude Code, Claude is the one that composes the subagent's task prompt. It receives your entire message and builds the instructions from your request. To direct a task this way, press `@`, select the subagent in the typeahead list that also serves for files, and add your request, for example `@"code-reviewer (agent)" look at the auth changes`. This method is called an @-mention.